Tool confirmations and other tool calls from a dynamic workflow run's threads might still be waiting on the client after a `user.interrupt` in Claude Managed Agents (beta). The interrupt stops the agent's turn, but it is not a way to dismiss calls that the run's threads already made. The client has to answer every call that is still waiting. For a call that asks for confirmation, the way to cancel is to deny it.